A legal-research startup offboards clients by revoking each client's current access token. For clients linked under an older permission, the billing link to their Claude organization survives the step.

Those links were approved with `org:billing_attribution`, the deprecated scope that `billing:attribution` replaces in Claude Platform OAuth (beta). Normally, sending `token` to `https://auth.claude.com/v1/oauth/revoke` ends the whole connection, meaning the customer-approved link, and all of its tokens. An access token from a deprecated-scope connection is the exception: sending it ends only that token.

To end such a connection, the startup sends the client authentication parameters with one of two identifiers. `connection_id` takes an `ocon_` ID and ends that connection. `user_profile_id` takes a `uprof_` ID and ends all of the app's connections on that customer's user profile.

Even after the connection ends, an access token issued under the deprecated scope might keep working until it expires, and access tokens last up to 1 hour.